Moving an application from one Claude model to another, say from `claude-opus-4-8` to `claude-haiku-5-5`, does not take away its ability to work with Arabic or Simplified Chinese text. No model in the Claude lineup is left out of this capability, which Claude Platform calls multilingual support and offers on every model. It spans most world languages that use standard Unicode characters, for input as well as output.